`asyncio.create_task(worker.run())` gives a Python `EnvironmentWorker`, the self-hosted worker for Claude Managed Agents (beta), a task that can be canceled. Cancellation lets the worker stop its in-flight work item and upload changed memory files before exiting, which is why it is preferred to killing the process. Bind `task.cancel` to `signal.SIGINT` and `signal.SIGTERM`, and suppress `asyncio.CancelledError` while awaiting.

```python
task = asyncio.create_task(worker.run())
loop = asyncio.get_running_loop()
for signum in (signal.SIGINT, signal.SIGTERM):
    loop.add_signal_handler(signum, task.cancel)
with contextlib.suppress(asyncio.CancelledError):
    await task
```